At a marina, a Go daemon asks Claude to rewrite the sea forecast in plain language for boat owners. Tracing is set up lazily, the first time someone opens the admin page. The dawn bulletin runs hours before any staff log in, and it is the one call that the developer can never find a record of.

Timing explains the gap. To trace the Anthropic Go SDK with OpenTelemetry, the tracer provider (the object that creates spans, the timed records of each operation) has to be registered before the first call that should be traced. The setup moves out of the admin handler and into startup:

```go
provider := sdktrace.NewTracerProvider(sdktrace.WithSyncer(exporter))
defer provider.Shutdown(ctx)
otel.SetTracerProvider(provider)
otel.SetTextMapPropagator(propagation.TraceContext{})

client := anthropic.NewClient()
```

`exporter` is where spans are sent, such as one made by `stdouttrace.New(stdouttrace.WithPrettyPrint())`. The bulletin scheduler starts only after `otel.SetTracerProvider(provider)` has run.